**Why a 200 from the Claude API's telemetry test does not mean success**

A status of 200 from the Claude API's telemetry destination test endpoint does not show that the test passed, because the endpoint returns 200 both when the OpenTelemetry destination answered with a 2xx status and when it did not.

```
POST /v1/organizations/telemetry_destinations/{destination_id}/test
```

The caller finds the outcome in the response's `result`. Its type is `success` or `failure`, and a failure gives its reason in `error`. The type that describes this outcome is `TelemetryDestinationTestResult`.